**SDK toolsets: four things the developer supplies**

Claude's browser and computer toolsets, in beta in the Python and TypeScript SDKs, connect Claude to an environment that you provide. They ship without a browser, a desktop, a ready-made driver (the code that operates the browser or desktop), or a URL policy (your check before `navigate`). A partner integration is one way to get a driver. Implementing your own is the other, for example with a browser automation library such as Playwright.